To make the word "Google" point to `https://www.google.com` in a .docx file built with the `docx` JavaScript library, the word goes in a `TextRun` with `style: "Hyperlink"` and the address goes in a `link` property. Both are wrapped in one object that is placed in a Paragraph's `children`. The resume-generator demo's `docx-js.md` tutorial, in Anthropic's claude-agent-sdk-demos repository, uses `ExternalHyperlink` as that wrapper:

```javascript
new Paragraph({
  children: [new ExternalHyperlink({
    children: [new TextRun({ text: "Google", style: "Hyperlink" })],
    link: "https://www.google.com"
  })]
})
```